An agent loop on the Claude API pays for its system prompt, tool definitions and prior turns again on every request, so a developer looking to cut spend should ask which change saves the most. Across all the models and benchmarks Anthropic measured, the answer was prompt caching: no other single lever reduced cost as much. The several-fold drop in agent-loop cost depended on high hit rates, meaning that most of the input was read from the cache.